**Q: I always figured batch mode for Claude was plain text in, plain text out. My requests include images and tool definitions, so do I have to stay on the regular endpoint?**

No, batching isn't restricted to plain text. The Claude Message Batches API, which runs Messages API requests asynchronously at half the standard price, supports most Messages API features. Vision, tools and caching are all included, so requests with images and tool definitions can go into a batch. Each batch entry carries its Messages API parameters in a `params` object.

"Most" does leave a short list of exceptions. A batched request can't set `stream`, `speed`, `fallbacks` or `max_tokens: 0`, and it can't use async tools, which means the wait tool or `status` on a `tool_result`.